Finding out which subject is scheduled for today means reading the student's study plan, and in Anthropic's claude-for-legal law-student plugin that is what `/law-student:bar-prep-questions` does. Information also flows into the plan: results are written to its `session_history` log by the session command, which is invoked with a subject and a number.

```
/law-student:session <subject> <n>
```